Sellers who want help researching a company, getting ready for a call, looking over their pipeline or writing a draft update for their customer relationship management (CRM) records can do all four with one Anthropic plugin. Its name is Salesforce in Claude, and the Anthropic article "Bringing Salesforce into Claude" announced it as a new plugin for these tasks.